HTTPS, port 443 and protobuf encoding are what the Claude API expects from the server that receives its OpenTelemetry spans. A receiver on another port has to be reconfigured or fronted by a load balancer or reverse proxy. That applies to an OpenTelemetry Collector left at its default of 4318. A server that meets all three conditions can be the OTLP/HTTP endpoint of a destination.